**Timestamps and actor IDs in `anthropic_federation_issuers`**

Items from the `anthropic_federation_issuers` data source in the Anthropic Terraform provider include `created_at`, which tells when the issuer was created, and `updated_at`, which tells when it was last updated. Three more attributes name an actor by tagged ID, prefixed `user_` or `svac_`. `created_by_actor_id` holds the actor that created the issuer, `updated_by_actor_id` the actor that last updated it, and `archived_by_actor_id` the actor that archived it.